**Vocabulary of the end-customer ZDR application path**

These terms apply on Claude Platform when Anthropic has told a vendor that the vendor's customers apply to Anthropic directly for zero data retention (ZDR) on Covered Models. A vendor that checks and marks its customers itself follows a different route.

**End customer.** A customer of the vendor. To qualify for the application, it has to be an established company that Anthropic can verify from public records, hold a direct agreement with the vendor, and use the vendor's product for its own internal business use. All three conditions are required.

**`passthrough` user profile.** The profile type for a company that buys API access from the vendor. Such a company can't obtain ZDR through this application.

**Enrollment link.** The link that the vendor sends and from which the end customer applies.

**Verification Portal.** The site at portal.anthropic.com where the application is filled in. Anthropic reviews each one, and the review can take several weeks.

**Legacy ZDR arrangement.** The arrangement that provides ZDR. The organization that serves end customers must have it, and a vendor without one asks its account team.

**Platform Zero Data Retention terms.** The terms that extend the Legacy arrangement's ZDR to the Covered Models they cover. They don't select customers. Anthropic's approval determines which end customers can use ZDR on those models.

**Eligible.** On this path the word has one meaning: Anthropic approved the end customer. Meeting the three conditions above is not the same thing.

**The two workspaces.** One has ZDR and serves approved end customers. The other has 30-day retention and serves all others. Until approval, every request an end customer makes to models that the terms cover goes through the 30-day workspace.